The Claude API's Update User endpoint, `POST /v1/organizations/users/{user_id}`, accepts four roles when the organization is a Console or API organization: `user`, `developer`, `billing` and `claude_code_user`. One of them goes in the `role` body parameter as the member's new organization role. The `admin` role cannot be assigned through the API. These four values apply to Console and API organizations; Claude Enterprise organizations accept a different set, `user` and `managed`.